Which terms govern an app's use of Claude accounts for sign-up and login? The developer's agreement with Anthropic does, and the Commercial Terms of Service are an example of such an agreement. The Service Specific Terms apply alongside it. Anthropic provides the feature as prerelease software under those documents, with a warning that it may not fit production use and may change in behavior, endpoints, or parameters. That status is called Beta Service, and it is the status of signing in with Claude on Claude Platform.